Users who need everything Excel offers have two routes out of a spreadsheet that Claude built: export it to .xlsx or CSV, or turn to Claude for Excel. Anthropic offered these options because, as of the beta launch on November 10, 2026, it described the spreadsheet functions as simple for now. The product with that limit is Claude Sheets.